**Running a particular Skill on demand in Excel, PowerPoint, Word, or Outlook**

When you know which Skill (reusable task recipe) you want, you don't have to wait for Claude to apply it automatically. Claude for M365 lets you choose from a list of Skills for the app you have open, with those irrelevant to that app left out. A Skill can therefore be absent from the list simply because it doesn't suit the current app. To open the list, type `/` in the add-in's sidebar, then select the Skill.